**What an extraction tool does for Claude on Amazon Bedrock**

An extraction tool is a tool defined so that its input parameters match the exact structure of the data an application wants from Claude on Amazon Bedrock. The prompt does not ask Claude to format its reply as JSON. Claude "calls" the tool, and the arguments of that call are the extracted data. For example, an `article_details` tool with `title`, `author` and `topics` parameters receives an article's title, author and key topics as its arguments.